**When Claude Tag channel setup succeeds but its settings are refused**

An error response to a Claude Tag setup request does not always mean that the Slack channel was left alone. If the refusal concerns the `settings` sent with the request, the channel remains set up, with none of its settings set, and its identifier can be read from `details.slack_channel_id` in the error. The cause is that setup happens first and `settings` is applied separately, the way an update would apply it. This describes the Claude API's beta Organization endpoint Set Up Slack Channel:

```
POST /v1/organizations/claude_tag/slack_channels
```